Why would a workspace show a request cap and an input cap but nothing for output? The developer of a wedding-speech writer, reading the Claude Opus 5.5 row for her workspace, assumes the response was truncated.

It is complete. In the Rate Limits API, workspace overrides are stored per limiter type, and the default response from `/v1/organizations/workspaces/{workspace_id}/rate_limits` shows only those overridden. An example entry for the group containing `claude-opus-5-5` and `claude-opus-5-6` has this `limits` list:

```json
[
  { "type": "requests_per_minute", "value": 1000,
    "org_limit": 4000, "source": { "type": "workspace" } },
  { "type": "input_tokens_per_minute", "value": 500000,
    "org_limit": 10000000, "source": { "type": "workspace" } }
]
```

`output_tokens_per_minute` is missing, so the workspace takes the organization's value for it, which is 800000 in the matching organization example. Her code should fill gaps from `/v1/organizations/rate_limits` or pass `include_inherited=true`. Both endpoints need Admin API credentials.